**We're on Claude Enterprise, I'm the Organization Owner, and I've got the scvi-tools ZIP sitting in my downloads. I keep clicking around and can't work out where it goes. What's the path?**

In Claude.ai, open your organization's skills and plugins, select the add button at the top, and upload the skill ZIP file you downloaded. That is how an Organization Owner on a Team or Enterprise plan adds the scvi-tools skill, also called the scVI-Tools skill bundle for single-cell analysis. Before uploading, open Organization settings, search for "Skills", click the first result, and confirm that the switches for skills and code execution are both turned on.